The values `2026-10-21` and `dreaming-2026-04-21` appear in every documented example of listing dreams through the Claude API. The first is sent in the `anthropic-version` header and the second in the `anthropic-beta` header. Both headers are marked optional on the beta List Dreams endpoint, `GET /v1/dreams`, as is a third header it accepts, `anthropic-workspace-id`.